**Q: I'm new to the Anthropic Terraform provider, so bear with me. In the Claude Tag Slack workspace data source I see a `slack_channel` entry under the sources for the model and the reply mode. What's inside it, and what does the value look like?**

Each one contains a single read-only String, `slack_channel_id`, which is the channel's identifier and starts with `slch_`. The data source is `anthropic_beta_claude_tag_slack_workspace`, and its `sources` attribute reports which settings level each value in `settings` comes from. The two paths are:

```
sources.model.slack_channel.slack_channel_id
sources.reply_mode.slack_channel.slack_channel_id
```

That `slch_` value has a different form from Slack's own channel identifier, which starts with `C` or `G` and appears under `slack_grid_channel.slack.channel_id`.